**Tappable hotspots on a sheet music scan**

Emeka's piano practice app sends 2000x1500 px scans to Claude Haiku 4.5 through the Claude API and asks for a box around each dynamic marking. Drawn over the scan, the boxes miss their targets, and he has been nudging them by hand.

Claude reports bounding boxes and points as absolute pixel coordinates on the image it processes, after any resizing. On the standard resolution tier, which Claude Haiku 4.5 uses, a 2000x1500 px image is downsized to 1269x952 px, so the numbers describe that smaller copy.

There are two remedies. Emeka can pre-resize each scan to fit the model's limits, so that the image he displays is the one Claude processes. Or he can rescale the returned coordinates to the original, following Claude's resizing and padding rules. Either way, localization output is approximate and should be verified before the app relies on it.